**What goes in a Claude API tool definition, and where do I send it?**

A tool is a JSON schema with three parts: a name, a description, and an input schema. You pass your tools to Claude in the request body as a `tools` array. One entry looks like this:

```json
{
  "name": "lookup_building_code",
  "description": "Look up a specific building code section by its identifier. Returns the full text of that code section.",
  "input_schema": {
    "type": "object",
    "properties": {
      "section": {
        "type": "string",
        "description": "The building code section to look up"
      }
    },
    "required": ["section"]
  }
}
```

The `name` identifies the function, the `description` is what Claude reads to decide whether to call it, and `input_schema` lists the inputs the function takes, including which ones are required. To offer several tools, put one such object per tool in the same array.